Does introducing extensions create compatibility problems with the core Model Context Protocol specification? At the level of the framework it does not, since the mechanism only adds to the core protocol. A particular extension is a different matter, as each one may bring its own backwards compatibility concerns. This distinction between the purely additive framework and the optional extensions built on it is drawn in SEP-2133, the Extensions proposal created on 2025-01-21. As a Final proposal, it does not reflect protocol changes made after its acceptance.